A two-thirds vote of Core Maintainers governs the Model Context Protocol (MCP) project during any period in which not a single Lead Maintainer remains. That arrangement is temporary, because the Core Maintainers are required to name a successor within 30 days, and a majority vote is what that appointment takes. Both numbers come from the Lead Maintainer succession rules in SEP-2148, the Specification Enhancement Proposal titled MCP Contributor Ladder (created 2026-01-15).